Failures on an eval depend on which model produced them, so edits that removed one model's failures are not assumed to help another. This matters when the artifact coming out of a `/claude-api hillclimb` run on a Claude-powered app is going to serve several models. Ahead of any recommendation, the winning version gets a single run on every model it was not tuned on, with results listed separately for each. That run is the second-model check.